The client ID of the app registration that stands for the Claude API audience in your Microsoft Entra tenant is what a v2.0 Entra token carries in its `aud` claim. Anthropic compares that claim with your configuration during a Workload Identity Federation exchange, and anything short of exact equality is an audience mismatch that fails the exchange. Decode a real token, copy the `aud` string as it appears, and enter it as the `audience` of the Anthropic federation rule.